**To turn on single sign-on for our LLM gateway in Claude Desktop, I set `inferenceGatewayAuthScheme` to `"sso"`, right? That's what our older profile has.**

That value is deprecated. In Claude Desktop on third-party (3P), the replacement for `inferenceGatewayAuthScheme: "sso"` is `inferenceCredentialKind: "interactive"`, so use that in new configurations:

```json
{
  "inferenceCredentialKind": "interactive"
}
```

Your older profile isn't broken. The original `"sso"` value keeps working, and no end date has been set for it. The current values of `inferenceGatewayAuthScheme` are `bearer` (the default) and `x-api-key`, which choose whether the gateway credential is sent in an `Authorization: Bearer` header or an `x-api-key` header.